**Q: I heard you can now restrict API keys by IP address yourself. Where is that, and can my org use it?**

It is in the Claude Console, on the Security page. Anthropic announced the feature on November 5, 2026, as a beta: organizations can set up their own IP allowlist, meaning a list of network addresses from which requests are accepted. The announcement lists two account types for it, Enterprise and API, so an organization on either one is in scope. On the Security page the IP allowlist can be turned on, and the allowed addresses are listed there. As of that November 2026 announcement, the feature carried beta status.